**Glossary: the vocabulary of host-side memory management in Claude Managed Agents**

Memory stores are a public beta feature of Claude Managed Agents, under the `agent-memory-2026-07-22` header. The names below are those of the Python SDK.

**Memory store.** A workspace-scoped collection of small text documents that persists across sessions. Each document is a *memory* with a `path` and a `mem_...` ID.

**Host-side management.** Working on a store from application code through `client.beta.memory_stores.memories`, as opposed to the agent using its file tools on the mounted directory inside a session. It serves three purposes: review workflows, fixing memories that are wrong, and seeding a store out-of-band.

**`MemoryPrefix`.** A directory-like node that `memories.list` returns next to `Memory` entries in a hierarchical listing. Its `type` is `"memory_prefix"` and it carries only a `path`. Code that wants a field such as `content_size_bytes` has to test `type` first.

**`path_prefix`.** The `memories.list` argument that scopes a listing. End it with a slash when you mean a directory: `"/notes/"` selects `/notes/a.md` and leaves out `/notes_backup/old.md`.

**`depth`.** A separate `memories.list` argument that limits how far the tree walk goes.

**`precondition`.** The `memories.update` argument that provides optimistic concurrency for read, modify, write-back flows. One type is supported, `content_sha256`, written as `{"type": "content_sha256", "content_sha256": mem.content_sha256}`, where `mem` is the memory as it was read.

**`memory_path_conflict_error`.** A `409` meaning that a path is already occupied. Two calls can produce it: `memories.create` aimed at a taken `path`, in which case the error names the occupant in `conflicting_memory_id`, and `memories.update` renaming a memory onto a taken path.